Qonto MCP, which brings a Qonto business account into Claude, ties Claude's access to the user's own. The Qonto listing in the Claude marketplace states: "Every action runs with the same access you already have in the Qonto app." By that account, each action Claude takes through Qonto MCP carries the access that the connected user holds in Qonto.